Unreconciled bank lines are the "needs attention" signal for a Xero ledger in the month-end-prep skill of Anthropic's Small Business plugin. The term covers money that moved but, at month end, has not been matched to a bill, an invoice, or a spend/receive transaction. QuickBooks signals such as "Uncategorized Expense" and "Ask My Accountant" do not come up in Xero, because Xero requires an account code when a bank line is reconciled.